Maintainers and contributors in the Model Context Protocol (MCP) project should be able to finish routine administrative tasks on their own by using self-service workflows. Self-service still includes approvals, and project governance is what defines them. Reaching this state is one way success is judged for the MCP Infrastructure Working Group, which implements governance decisions through standard tools and workflows.